A founder with a limited Apollo allowance worries that each lookup will quietly drain her balance. The Apollo plugin's enrich-lead skill addresses this directly in its second step, where Claude enriches the person, meaning it retrieves their contact details from Apollo.

The tool for this step is `mcp__claude_ai_Apollo_MCP__apollo_people_match`. The skill carries a credit warning for it: "Tell the user enrichment consumes 1 Apollo credit before calling." So the instruction is for Claude to state the cost first and make the call afterward, not the other way around.

When the founder runs `/apollo:enrich-lead` on an investor's name, she should see a notice that the enrichment uses 1 Apollo credit before the match call goes out.